**I write code for a living and want to put a program of mine under the GPL. Someone said I might need paperwork from my company first. True?**

Possibly, yes. The appendix of the GNU General Public License v3.0, "How to Apply These Terms to Your New Programs", advises that you get your employer, if you work as a programmer, to sign a "copyright disclaimer" for the program, if necessary. The same advice covers a school, if you have one. For more on this and on how to apply and follow the GNU GPL, the appendix refers readers to https://www.gnu.org/licenses/. The advice appears in the GPLv3 text reproduced in THIRD_PARTY_NOTICES.md of the anthropics/skills repository, where the license is listed for FFmpeg 7.0.2.